Limiting which companies Claude can reach in Breezing, and what it may do in each one, is handled through the key that the Breezing connector runs on. Read or write permission is set per company, and only the companies that the user picks fall within the key's scope. That key is a Breezing API key, made in the company settings of the crypto accounting software, and it is revocable whenever the user decides.